**Q: Which log fields can change during a `matter-update` in the litigation-legal plugin, and do I have to answer for all of them every time?**

The `matter-update` skill in the litigation-legal plugin of anthropics/claude-for-legal names nine fields in the matter log, `_log.yaml`, that an event might affect: `status`, `stage`, `risk`, `materiality`, `exposure_range`, `next_deadline`, `outside_counsel`, `internal_owners` and `legal_hold`. For `legal_hold`, the question is whether the hold was refreshed, expanded or released. You shouldn't be asked about all nine on every update. The skill's instruction to Claude is "Only prompt for fields likely affected by the event type," so the questions depend on the category of event being logged.